Yuki writes code for a university research lab and has been asked to produce an agent that can carry out work on its own. She has never built one and wants a starting guide written for programmers, not for managers.

Claude Academy's "Get started with Claude Managed Agents" is aimed at developers and shows how to create a first autonomous agent with the Claude API. Claude Managed Agents is a suite of APIs for building production-ready agents, where the developer defines the tools, environments and success criteria. Yuki can read "What is Claude Managed Agents?" for that overview and then follow the getting-started guide to create her agent. Both appear under "Build your own multiplayer agent" in the collection "Building effective human-agent teams".